**Limits of a Principal Access Boundary policy on Claude Tag's identity**

A Principal Access Boundary policy restricts Claude Tag's Google Cloud identity to listed organizations, folders, or projects, and it has two limits to check before creating it. Covered permissions are only those Google Cloud lists for the policy's enforcement version, so the identity can still use an unlisted permission outside your organization. Public resources are also affected: the identity loses access to Google-owned ones, such as BigQuery public datasets, unless you make it eligible for resources in the Google-owned organization.